**Q: I'm new to this. We have Unified Claude turned on in Claude Desktop on 3P. When I start a task from the home screen and it runs `npm`, where does that command actually execute?**

It executes in the sandboxed shell. With Unified Claude on, a task started from the home screen of Claude Desktop on 3P runs its commands there. The sandboxed shell is the isolated environment for commands the agent (the Claude Code engine) runs in a task, such as `curl`, `pip` and `npm`.

For networking, this means the shell's proxy rules apply to those commands. By default, the shell follows the OS proxy settings on macOS and only the user's own proxy settings on Windows. On Linux, no proxy settings reach it and its commands connect directly.